**My `PermissionRequest` hook in Claude Code exits 2 to refuse the request, the same way my `PreToolUse` hook does, but it never denies anything. Bug?**

That is expected behavior. On `PermissionRequest`, Claude Code doesn't read exit code 2 as a decision, even though the same code blocks the tool call on `PreToolUse`. To deny a permission request, have the hook exit 0 and print JSON to stdout that denies it through the event's `decision` object. Print nothing else on stdout, or Claude Code can't read the object as JSON.

If you also want the request denied when the hook itself breaks, set `"onFailure": "block"` on it (Claude Code v2.1.295 or later). On `PermissionRequest`, a failure with that setting denies the request.